**Versioning options for a Claude Code plugin**

*Is `version` in plugin.json mandatory? I push small changes constantly and hate bumping numbers.*

It can be left out if your plugin is in a git-hosted marketplace. A Claude Code plugin has two versioning approaches, and you should pick one before the first release:

- **Explicit version:** set `version` in `plugin.json` and increment it on every release.
- **Commit-based:** omit `version` in a git-hosted marketplace, and Claude Code uses the commit SHA instead.

The second option fits your workflow. Avoid the halfway state of setting `version` and then pushing without changing it, since users who added your marketplace from its repository keep the old copy. Also, if you omit `version`, run `claude plugin validate` without `--strict`, because that flag fails the run on a missing `version`.